**Q: Security question. When Claude Tag calls PagerDuty, does our API key get placed inside Claude's sandbox?**

The key is added outside the sandbox. For the Claude Tag PagerDuty connector, a component called the Agent Proxy injects the PagerDuty credential at the network boundary, which sits outside the sandbox.

The credential in question is the PagerDuty API key that an admin entered in the "Claude's API key" field of the connect form. It is Claude's own credential rather than a person's login, and the connector uses it against PagerDuty's HTTP API at the host listed under "Allowed websites", preset to `api.pagerduty.com` (or `api.eu.pagerduty.com` for EU service region accounts).